A filter in an event lighting company's Claude reviewer drops anything that looks like a test, returning HTTP 400 when `source.application` is `config-test`. After an outage is fixed, real traffic never returns.

That filter is rejecting the recovery check. The reviewer is an AI security server for Inference hooks (Claude Enterprise organizations only), where sustained webhook failures trip a circuit breaker and stop enforcement. Beginning 3 minutes after the trip, Anthropic sends the same synthetic prompt that **Test connection** sends, at most about once per minute. It is signed like any other request and contains no user content.

The server should verify the signature and respond normally, with HTTP 200 and a verdict such as:

```json
{"action": "allow"}
```

This applies even to a server that handles only files. A valid verdict resets the breaker, while a 400 leaves it tripped.